The health features of Claude for iOS (in beta, for US users on Pro, Max, or Ultra plans) read what is stored in Apple Health, so data can be missing simply because it isn't being recorded. Some data types require an Apple Watch or a compatible device. A second cause concerns history: when tracking of a metric began only recently, there may not be enough historical data for Claude to analyze a trend.